An enablement lead, Kofi, wrote company-wide instructions for drafting release notes and put them in the organization's library on claude.ai as a plugin. A week later, Claude Tag in Slack shows no sign of using them.

The packaging was right. To give Claude organization-wide skills, you package them as a plugin. Anthropic provides plugins for common tools and processes, and an organization can add its own from a skills repository.

The missing step is activation. Adding a plugin to the library on claude.ai makes it available to Claude, not active. It takes effect only where it is added in Claude Tag: all of Slack, a bundle, one workspace or channel, along with a connector, or by a channel member's confirmed request. For all of Slack, an admin selects the **Skills and plugins** tab under **Claude's access**, clicks **Add**, picks the plugin, and clicks **Add**.